# Troubleshooting Claude for PowerPoint: Conversations and Models

These entries cover the Claude for PowerPoint add-in (Pro, Max, Team, and Enterprise plans).

**An old conversation appears when the pane opens.**
In a presentation where you have used the Claude pane before, it reopens your most recent conversation for that presentation and shows a notice. Select New chat to begin fresh.

**A copied or renamed deck does not reopen the conversation.**
In a copy of the presentation, or the same presentation under another name or folder, the pane offers the conversation instead. Select Continue to reopen it.

**History is missing on a second computer.**
Chat history is stored locally in the browser using IndexedDB and is not synced across devices.

**History is missing on Windows.**
After the September and October 2026 Microsoft 365 updates on Windows, some users were missing chat history and uploaded skills, an issue Anthropic reported working on with Microsoft.

**History survived a reinstall.**
Neither reinstalling nor switching between Claude add-ins removes it. Clear it from Settings at any time. Doing so deletes only the browser copy, not messages or attached files that Anthropic keeps.

**A long session moved into a new conversation.**
Auto-compaction did this. Longer conversations are compacted automatically into new ones to avoid running out of context.

**A model from Claude.ai is not listed.**
Claude for M365 offers a curated subset of models that work best for Office tasks, and a model shows only if your role permits it under your organization's model access settings. On Amazon Bedrock, Google Cloud Vertex AI, Microsoft Foundry, or an LLM gateway, that platform and your admin's configuration determine the list instead.